Twelve sequential model calls mean twelve separate waits for a first token. Each request a multi-turn agent sends to the Claude API carries its own time to first token (TTFT), so how many calls the task takes is frequently the biggest share of the delay. Reducing that count, and arranging for calls to run at overlapping times, is the lever known as agent-loop efficiency.